# How to run a sensitivity analysis with the trade-study-report skill

The trade-study-report skill in the Claude for Manufacturing plugin gives Claude a procedure for testing a trade study's ranking against changes in the criterion weights, the percentages assigned to criteria such as cost and mass.

**Set the range.** Vary the weights over the values a reasonable reviewer would actually consider. Do not sweep every mathematically possible combination. Then answer four questions.

1. **Does the winner change?** Recompute the ranking at each weighting in the range. When one option comes first throughout, the recommendation is strong and defensible, and the memo should state that plainly.

2. **At what weighting does it flip?** If the winner does change, give the actual numbers at which it changes. A general caveat such as "the ranking is sensitive to weighting" is not acceptable, and bare totals for the top two options tell a reviewer nothing about how far to trust the result.

3. **Which criterion is the decision actually sensitive to?** Some criteria can move a long way with no effect on the outcome, while a single one often decides everything. Name that criterion. Resting entirely on the cost weighting is a different conversation from resting on manufacturability, even when both point to the same option today.

4. **Is there an option that never wins under any plausible weighting?** Say so if there is. An option that loses across the entire plausible range is not a close alternative and is not in contention. The memo can recommend dropping it from further consideration instead of keeping it as a hedge.